**We maintain project spend tooling in four languages. Got a cheat sheet for how the SDKs spell the fields?**

Here are the names for Usage and Cost Analytics API reports by project and for the Claude Enterprise Analytics API name lookups:

| API field | Java | PHP | C# and Go |
| --- | --- | --- | --- |
| `claude_project_id` | `claudeProjectId` | `claudeProjectID` | `ClaudeProjectID` |
| `project_id` | `projectId` | `projectID` | `ProjectID` |
| `project_name` | `projectName` | `projectName` | `ProjectName` |
| `time_bucket_width` | `timeBucketWidth` | `timeBucketWidth` | `TimeBucketWidth` |

C# and Go also capitalize `amount`, `usage` and `cost` as `Amount`, `Usage` and `Cost`. Watch the ending of the ID fields: Java writes `Id`, whereas PHP, C# and Go write `ID`. Reports by project are in beta for Claude Enterprise organizations with access to project tags.